# Briefing: repeating Claude Tag write requests

Scripts that manage Claude Tag through Anthropic's beta API need to know what a second copy of a request does, because the answer differs by endpoint.

**Create Bundle makes a duplicate.** A Bundle is a named object that can hold Plugins, repositories, credentials and domains. Its `display_name` is not unique, so sending `POST /v1/organizations/claude_tag/bundles` twice produces two Bundles. A script that meets a timeout or a 5xx error should wait briefly, list the Bundles with `GET /v1/organizations/claude_tag/bundles`, and only then decide whether to send the request again.

**Remove Slack Channel returns 404 the second time.** Once `DELETE /v1/organizations/claude_tag/slack_channels/{id}` returns, that identifier answers 404, and a repeated removal gets the same status. A 400 is a different result: removal gives it for a group direct message and for a channel holding configuration this API does not manage.

**A refused update stores nothing.** Update Slack Channel (`POST /v1/organizations/claude_tag/slack_channels/{id}`) and Update Slack Workspace (`POST /v1/organizations/claude_tag/slack_workspaces/{id}`) keep no setting from a request in which any value is refused. The corrected request therefore has to carry every intended change again, since a setting left out is unchanged.

**Set Up Slack Channel can be repeated.** When the channel is already set up, `POST /v1/organizations/claude_tag/slack_channels` returns the existing channel.